A recipe app converts ingredient lists between metric and US units. Its code takes the first item in the response's content and displays it as the answer. After the upgrade to Claude Haiku 5.5, the display sometimes fails to show the converted list, although the request never asked the model to reason.

On Claude Haiku 5.5, adaptive thinking is on by default: the model decides when and how much to think. As a result, a Claude API response can begin with one or more `thinking` blocks even if the request says nothing about thinking, and the first block is then not the answer. Skipping exactly one block doesn't solve it either, since there may be several. The code has to look at each content block's `type` field and select by that, ignoring position.